An agency that runs several organizations in Claude for Government does not set up identity again for each one. The configuration is done a single time and then serves every organization. This works because the single sign-on connection belongs to the tenant, the top level representing the agency's whole deployment, and all organizations under that tenant share it.